Developers building a fully custom video session experience in a React Native mobile app with Zoom Video SDK work with the `@zoom/react-native-videosdk` package, event listeners, helper-based APIs and JWT tokens issued from a backend. The Claude skill written for that job is zoom-video-sdk-react-native, found in the partner-built Zoom plugin at `partner-built/zoom-plugin/skills/video-sdk/react-native/SKILL.md` in the GitHub repository anthropics/knowledge-work-plugins.